A platform engineer at an online retailer sometimes turns off the stronger model that his browsing agent consults, and he needs those requests to stop failing with a 400.

The Claude API's advisor tool (beta) leaves blocks in the message history, and they become orphaned once the tool is no longer declared in `tools`. Anthropic's May 13, 2026 guide to computer and browser use fixes this with a pre-send pass: whenever the advisor is disabled for a turn, walk the history and strip blocks of type `server_tool_use` with `name == "advisor"` and blocks of type `advisor_tool_result`. Its example function should be called before any request that doesn't include the advisor tool:

```python
def strip_orphaned_advisor_blocks(messages):
    """Remove advisor server_tool_use / tool_result blocks from history.
    Call this before any request that doesn't include the advisor tool."""
    for msg in messages:
        content = msg.get("content")
        if not isinstance(content, list):
            continue
        msg["content"] = [
            block for block in content
            if not (
                isinstance(block, dict)
                and (
                    (block.get("type") == "server_tool_use"
                     and block.get("name") == "advisor")
                    or block.get("type") == "advisor_tool_result"
                )
            )
        ]
    return messages
```